**Q: `/logout` always clears whatever profile Claude Code is using, doesn't it?**

It's the right step in just one case. For the active Anthropic profile (the one chosen by the `active_config` file, or a profile named `default`), the method depends on how you last signed in to it:

* From Claude Code, with a Console account and no API key: run `/logout`.
* With `ant auth login`: run `ant auth logout` in your shell.
* Any other active profile: take the profile's file out of the `configs/` folder in your Anthropic configuration directory, by default `~/.config/anthropic` on macOS and Linux or `%APPDATA%\Anthropic` on Windows.

To move to your claude.ai account, restart Claude Code and run `/login` next.